A game studio has a rack of build machines with its engine and asset tools already installed. An engineer wants a Claude agent to do its work there. He assumes that this means giving up Claude Managed Agents and writing the whole agent system himself.

That assumption is wrong, because Claude Managed Agents supports self-hosted sandboxes, meaning sandboxes that the customer hosts. The configuration that selects this option sets the type to `self_hosted`, written in shorthand as:

```
config:{type:self_hosted}
```

The setup also involves `ANTHROPIC_ENVIRONMENT_KEY`, so he should expect to deal with that name while preparing the studio's machines. Hosting the sandbox brings duties with it: the studio, as customer, owns hardening, egress, key custody and trust boundaries. Full setup instructions are at `https://platform.claude.com/docs/en/managed-agents/self-hosted-sandboxes.md`.